**Q: My agents need to both search the web and fetch pages. Which inference providers cover both in self-hosted Claude Managed Agents?**

Three choices give you both tools once web tools are turned on: `anthropic` (the Claude API), `foundry`, and `gateway` (your own model gateway) when its format is `anthropic-messages`.

| Provider | `web_search` | `web_fetch` |
| --- | --- | --- |
| `anthropic` | Yes | Yes |
| `foundry` | Yes | Yes |
| `gateway` with `anthropic-messages` format | Yes | Yes |
| `vertex` | Yes | No |
| `bedrock` | No | No |
| `gateway` with any other format | No | No |

Watch out for `vertex`, which offers search only. On a provider or format that lacks a tool, agents run without that tool and no error appears.